A developer advocate has updated the sample commands shown in the short animation on a project's front page. The animation still shows the old commands, and she needs to learn how it was made so that she can refresh it.

The project is anthropics/anthropic-cli, the GitHub repository for the `ant` Claude Platform CLI. The demo GIF at the top of its README is recorded with VHS, a tool found at github.com/charmbracelet/vhs. The recording is made from the file `.github/demo.tape`.

The contributing guide says that after changing the tape or the examples that it shows, a contributor re-records the GIF with this script:

```sh
$ ./scripts/record-demo
```

Her edit to the examples is one of those two cases, so she runs `./scripts/record-demo`.